A client service associate has to follow up on one line of a household's private-fund summary. The firm uses several systems, and a single blended list would leave him opening each in turn to find the record.

Anthropic's Claude for Financial Advisors plugin addresses this in its alts-brief skill, which reads iCapital, Addepar and CAIS. Where more than one platform returns data, the skill tells Claude to label each figure with the platform it came from rather than merge everything into one undifferentiated list. It also forbids presenting a figure from one platform as though it came from another. Two reasons are given: the advisor needs to know which system to open to act on a row, and the platforms are not reconciled to each other. Because they aren't reconciled, the skill says, labeling each preserves information that a single pick would lose.